A principal observing math lessons is tired of plans that say only to walk around and watch, with exit-ticket piles labeled in ways nobody can apply. What standard does Claude's plan have to meet?

The Formative Check in the math teacher plan of the `k12-lesson-differentiation` skill (anthropics/k12-teacher-skills) requires two elements. The first is a mid-lesson checkpoint naming a specific trigger or artifact, for example: "After P2, scan whiteboards: if fewer than half show a correct representation, pause and remodel with a tape diagram before P3". "Circulate and observe" does not pass.

The second is an exit ticket with explicit sort criteria for that particular lesson, stating what a student must produce to land in buckets such as Got it, Almost there and Needs re-teaching. Almost there might mean a correct answer with no explanation. Generic bucket labels without lesson-specific criteria do not pass.